**Q: Basic deployment endpoints in the Claude API beta? Need create, read, update and a way to retire one.**

These five cover it, with `{deployment_id}` as the ID of one deployment:

```http
POST /v1/deployments                           # Create Deployment
GET  /v1/deployments                           # List Deployments
GET  /v1/deployments/{deployment_id}           # Get Deployment
POST /v1/deployments/{deployment_id}           # Update Deployment
POST /v1/deployments/{deployment_id}/archive   # Archive Deployment
```

Creating and listing share the `/v1/deployments` collection path, using `POST` and `GET` respectively. Reading and updating one deployment share the path with its ID, again split between `GET` for the read and `POST` for the update. To archive a deployment, send `POST` to its `/archive` subpath.